**Q: Dremio's MCP server: what does it let an agent do, and through what?**

Three things, according to the Dremio Cloud listing in the Claude marketplace: access, query and reason over enterprise lakehouse data, and do so securely. MCP stands for Model Context Protocol, and Dremio provides the server. The route to the data is Dremio's unified semantic layer. In the listing's words, the server "allows AI agents to securely access, query, and reason over enterprise lakehouse data through Dremio's unified semantic layer." The same listing adds that agents interact with data exactly as users do in Dremio, respecting shared business definitions along with access controls.